**Q: If an admin dismisses someone's request for the Developer role, nothing changes for that person. So Claude's compliance feed wouldn't log it, right?**

It does log it. In the Compliance API feed (`GET /v1/compliance/activities`), `admin_request_resolved` is recorded when a member's request for admin action is approved or dismissed, even if the decision changed nothing else about the member.

The original request appears as `admin_request_created`. That type covers requests from an org member for a seat upgrade, a role upgrade, a limit increase, joining the org, or an end-user invite.

Connector requests have a separate type: `admin_connector_request_resolved` records an admin approving or dismissing pending member requests to enable an MCP (Model Context Protocol) connector.